**Batch processing rejects two async markers**

Batch processing on the Claude API gives a request an `errored` result when the request uses async tools, the feature in which a slow call is answered right away and its outcome is sent later. Either of two things triggers the error. One is the wait tool in `tools`, which Claude calls when it has nothing to do until a result arrives. The other is a `status` field on a tool result. Send such requests to the Messages API outside a batch.